**Sending an attendee's poll response from a Zoom webinar app**

When an attendee answers a poll inside an embedded Zoom webinar, the app identifies the poll and describes the response as an array. Every entry in that array holds a `questionId` along with a list of `answerIds`. In the Zoom plugin's Meeting SDK webinars reference, part of anthropics/knowledge-work-plugins, the Web SDK method that takes the poll ID and this array is `submitPollAnswer`, found on the polling client from `client.getPollingClient()`. The question and answer IDs in the snippet serve only as examples.

```javascript
// Submit poll answer (attendee)
await pollingClient.submitPollAnswer(pollId, [
  { questionId: 'q1', answerIds: ['a1'] }
]);
```